**Adding a destination in the Claude Console to receive traces**

Getting spans straight from the Claude API takes one setup step: adding an OpenTelemetry destination in the Claude Console. The other source of spans is the Claude SDK, which emits them from Ruby, PHP, Java, Go, C#, TypeScript and Python code. These spans let a team follow Claude Managed Agents sessions and Messages API requests in its observability platform. Both paths belong to OpenTelemetry export, which Anthropic launched in beta on October 14, 2026.